Can an eval of a Claude app use real production inputs without writing sensitive content to disk? It can, if the runner retrieves each input at the moment the eval runs and the repository contains nothing more than the identifiers needed to look them up. The owner of the data may instead pull a sample and anonymize it themselves. Both are options that the `/claude-api build-eval` workflow gives when retention rules or PII make a raw copy unacceptable.